**The riv2025 long-horizon coding agent demo is under Apache 2.0, isn't it?**

Yes, the `anthropics/riv2025-long-horizon-coding-agent-demo` repository is licensed under Apache 2.0. It contains Anthropic's Long-Horizon Coding Agent Demo, an autonomous agent system that builds full-stack applications from GitHub issues using AWS Bedrock AgentCore and the Claude Agent SDK. The repository was built for the AWS re:Invent 2025 demo and is archived: the code is provided as-is for reference, no further updates, bug fixes or security patches will be made, and issues and pull requests will not be reviewed.